**Project Viewer role: download access to EFS bucket contents**

Viewer on a Google Cloud project is enough to download the objects in every bucket of that project, and this includes a customer-owned bucket for Enterprise Frontier Safeguards (EFS, beta). Any Transcripts and Safety Case files in the bucket aren't sealed, which means a person who downloads them can read them. The Editor and Owner roles go further, since their holders can change or delete the objects as well. Put more than one Anthropic organization in a single project only if you accept this access.